**Switching off Auto mode without chasing restarts**

A device administrator at a logistics firm decides at midday to turn off Auto mode, a permission mode in Cowork and Code, across a third-party (3P) deployment of Claude Desktop. She expects to message everyone and ask them to relaunch the app.

That isn't needed on Claude Desktop v5.1231.0 (2026-11-10), which changed `autoModeEnabled` set to `false` through device management to take effect without a restart. She sets the value through device management and waits for the app's next configuration check, which happens every 10 minutes by default. At that check, running Cowork tasks and Code sessions leave Auto mode and say so.

WSL sessions are the exception: they are not among the running sessions that leave Auto mode at the check.